**Q: In anthropic-sdk-typescript, what upkeep do hand-written union types and vendored code need?**

Some hand-written unions in the repository shadow unions that the generator produces, and `TracksToolInput` is one example. These have to be updated when the spec adds a member.

Vendored code, meaning code brought into the repository from elsewhere, has a documentation rule. The repository's CLAUDE.md asks contributors to state two things in `src/_vendor/<name>/README.md`, where `<name>` is the vendored code's directory: where the code came from, and what changed locally.